**Q: I've built a few skills in Claude Code that my coworkers keep asking for. What are my options for handing them out?**

Claude Code offers three distribution scopes, and the right one depends on who needs the skill. A skill is a `SKILL.md` file of instructions that Claude adds to its toolkit.

- **Project skills**: commit the `.claude/skills/` directory to version control so the skills travel with the repository.
- **Plugins**: add a `skills/` directory to your plugin, and the skills ship as part of it.
- **Managed skills**: deploy them across the whole organization through managed settings.

If the coworkers all work in one repository, committing `.claude/skills/` is the matching choice. For an organization-wide rollout, use managed settings.